**The outer request in sign-up from a connector**

The outer request is the one Claude sends to a developer's authorization server when someone signs up from a connector, part of the signing in with Claude beta. It asks for access to the person's account with the developer, and the developer's own sign-in request runs inside it. Its form doesn't depend on where the **Continue with Claude** dialog box was shown, so a single implementation on the authorization server handles every such place.